**Briefing: Zoom scope pairs that share an API list**

Several of Zoom's classic OAuth scopes come in pairs whose associated APIs are identical. This briefing draws on the classic scopes reference bundled with the Zoom plugin for Claude, kept in the anthropics/knowledge-work-plugins repository, and looks at three categories where that happens.

*Mail.* `mail:read` and `mail:read:admin` list the same 16 APIs. Six kinds of object can be both listed and fetched individually: emails, email threads, draft emails, labels, email filters and mailbox delegates. The other four APIs get an email attachment, get the mailbox profile, get the vacation response setting and list the mailbox's event history. What separates the two scopes is reach. `mail:read` reads the user's own mailbox content, whereas `mail:read:admin` reads all mailboxes' content under the account, together with account-level settings.

*Group.* `group:write:admin` and `group:master` share 21 APIs. Eight are the read APIs that `group:read:admin` also has. The rest create, update and delete groups; add, update and delete members; add and delete group admins; update a group's settings, locked settings and webinar registration settings; and upload and delete Virtual Background files. Of the two, `group:master` is the one for sub accounts' groups.

*Docs import.* Each scope for importing into Zoom Docs is offered in a plain and an `:admin` variant. `docs_file_uploads:write` and `docs_file_uploads:write:admin` create a file upload for docs import or attachments. `docs_import:write` and `docs_import:write:admin` create a new file by import. `docs_import:read` and `docs_import:read:admin` get the file import status. In these three pairs the reference gives both variants the same description as well as the same API.